Enterprises that want to carry one AI agent from idea to production with their own technical and business staff can follow the process Anthropic's forward deployed engineers run with customers. Anthropic published that process on December 7, 2026, in its Notes from the Field series, where forward deployed engineers and technical deployment leads pass on best practices drawn from real customer deployments. Abby Sticha is the author, and the piece is titled "How Anthropic's engineers turn ideas into AI agents."